`BetaClaudeTagDeletedBundleDomain` is the object that the beta Claude API returns, with HTTP 200, when Delete Bundle Domain succeeds. It confirms that a Claude Tag Bundle Domain was deleted. The object has two fields: `type`, whose value is `"bundle_domain_deleted"`, and `bundle_domain_id`, a string holding the identifier the Bundle Domain had.

```json
{
  "bundle_domain_id": "bundle_domain_id",
  "type": "bundle_domain_deleted"
}
```